The `/v1/sessions` endpoint starts a Claude Managed Agents session when it receives a `POST`, and it answers with an ID like `sesn_abc123`. The cURL example, sent under the Managed Agents beta header, references an existing agent, names an environment and sets `async_tools` to the type `enabled`.

```bash
curl -X POST https://api.anthropic.com/v1/sessions \
  -H "Content-Type: application/json" \
  -H "x-api-key: $ANTHROPIC_API_KEY" \
  -H "anthropic-version: 2026-10-21" \
  -H "anthropic-beta: managed-agents-2026-04-01" \
  -d '{
    "agent": { "type": "agent", "id": "agent_abc123", "version": 1 },
    "environment_id": "env_abc123",
    "async_tools": { "type": "enabled" }
  }'
# -> { "id": "sesn_abc123", ... }
```